**A compliance notice that stays on the Home tab but not in DMs**

A Slack user whose Claude organization has a restricted compliance configuration may see a notice in a DM with Claude or in Slack's assistant panel, then find it missing from the conversation later. In those two places, only that user sees the notice and it isn't kept. The Claude app's **Home** tab keeps displaying it. On all three surfaces, the Claude Tag notice reads "Claude in Slack is not available for your organization".